**Cloudflare Containers deployment of a Claude Agent SDK agent**

Cloudflare Containers can run the Python Claude Agent SDK research agent from the Claude Cookbook notebook "Hosting your agent". Setup has two parts. Point `wrangler.toml` at the notebook's `hosting/Dockerfile`, and define a class that extends `Container` with the agent's port as its default:

```javascript
// wrangler.toml points at hosting/Dockerfile
export class Agent extends Container { defaultPort = 8000 }
```

You get a URL with port 8000 exposed, and sessions persist when something is mounted at `/data`.